**Decision guide: which lesson matches your Claude Enterprise question?**

"Deploying Claude Enterprise with confidence: The five decisions that shape your rollout" is a Claude Academy course. Its lessons are grouped into named parts, and the lesson titles show where to look for a given topic. This guide covers the five parts in the middle of the course.

| If your question concerns | Go to the part | Lesson title |
|---|---|---|
| Having a single organization or several | Structure & Identity | "One organization or many" |
| The groups in your deployment | Structure & Identity | "Your groups" |
| Which surfaces a group receives | Access | "Surfaces each group gets" |
| Connectors | Access | "Connectors" |
| How customizations are governed | Governance | "Governing customizations" |
| Caps on spending | Spend | "Spend caps" |
| Spend management | Spend | "Managing spend" |
| What can be measured | Visibility | "Visibility: what you can measure" |
| Signs of adoption | Visibility | "Adoption signals" |

Two pairs of topics are easy to mix up. The word "group" appears in two lesson titles that belong to different parts: "Your groups" is under Structure & Identity, while "Surfaces each group gets" is under Access. Connectors and customizations are also separated, because "Connectors" is an Access lesson and "Governing customizations" is the Governance lesson.

Governance is the only one of these five parts with a single lesson. Structure & Identity, Access, Spend and Visibility have two lessons each, which brings the five parts to nine lessons.